A crossword-setting tool written in Ruby still targets an older Claude model, from before adaptive thinking. Its maintainer wants Claude to reason through tricky clues before answering and needs to know how much room to allow.

On older models, extended thinking is switched on with `type: "enabled"` and a token budget, `budget_tokens`. The number has two limits: at least 1024, and less than `max_tokens`. With the Anthropic Ruby SDK, where `older_model` holds the model ID:

```ruby
message = client.messages.create(
  model: older_model,
  max_tokens: 16000,
  thinking: { type: "enabled", budget_tokens: 4000 },
  messages: [{ role: "user", content: "Write a cryptic clue for LANTERN." }]
)
```

A budget of 4000 satisfies both limits, while 500 is too small and 16000 is not below `max_tokens`. This form doesn't carry forward: `budget_tokens` is deprecated on Opus 4.6 and Sonnet 4.6, and returns a 400 on Fable / Mythos 5/5.1/5.2, Opus 4.7+ and Sonnet 5+.